**The administrative burden in child welfare, as described in Anthropic's Binti case study**

Child welfare agencies work to ensure that children have safe, permanent homes. According to Anthropic's case study on Binti, a technology company that serves these agencies, the systems built for that purpose often leave social workers spending half or more of their time on administrative tasks instead of with children and families. This happens during a nationwide shortage of social workers. Turnover is made worse, the case study says, by staff frustration with outdated tools: 70-column Excel spreadsheets, paper forms, sticky notes and 20-year-old legacy government systems.

Felicia Curcuru, Binti's co-founder and CEO, described the pattern through the family interview: "Social workers spend hours interviewing a family in person. Then they have to go back to the office and spend 6-8 hours writing their notes and assessment of the interview." She added that people who entered the field to work with children and families "spend 50% or more of their time doing administrative work."

Write-up time is where the case study reports a measured change after Binti integrated Claude, Anthropic's AI model. Social workers using Binti's Claude-powered AI tools reported that writing a home visit report fell from 3-4 hours to under 2 hours, a 50% reduction. Some saw time savings as high as 75%. The 3-4 hour baseline for these reports is a separate figure from the 6-8 hours in Curcuru's description, and the savings are those reported by the social workers themselves.